**Got dollar figures for Claude Fable 5 delegating browsing work to Claude Sonnet 5?**

Anthropic has them for 10 selected problems from BrowseComp, a benchmark for browsing agents. A Claude Fable 5 orchestrator, which hands work to one Claude Sonnet 5 worker, averaged $6.45 USD per run against $11.99 USD for Fable 5 alone, about half. At the 90th percentile it cost $12 USD against $33 USD, about a third.

Three limits apply. The problems were ones that Fable 5 reliably solved on its own, so they represent routine work. The delegated figures carry a measurement band of about 20%. The 50 delegated runs are also the same runs used to pick the problems, and only Fable 5 alone was run again on the ten.